**Three money controls, one that makes jobs cheaper**

A freight broker runs a Claude API agent that compares carrier quotes. The developer wants each comparison to cost less and has listed every limit that Claude Platform offers, unsure which one lowers the average.

The one that lowers it is the task budget, a token allowance for a whole task. The model sees the allowance and paces itself against it, and that pacing is where the per-task saving comes from. Task budgets are in beta, are not available on every current model, and cost some pass rate, so the developer should test one on an eval.

The other two controls are backstops. A Managed Agents session budget is a hard dollar stop on a session, and a workspace spend limit is the final cap on the whole workspace. Both bound the damage from a runaway job, and neither saves money per task.